**Q: My stacked bar chart has a pile of categories and, honestly, nobody on my team can read it. Does the data-visualization skill in Anthropic's Data Analyst plugin have advice on this?**

**A:** It does. The skill, from the anthropics/knowledge-work-plugins repository, includes stacked bars with many categories in its list of charts not to use in certain cases. The reason it gives is that the middle segments are hard to compare. It recommends two replacements: small multiples, a grid of small charts with one panel per category, or grouped bars. The warning applies to the many-category case; the skill still names the stacked bar chart as its best choice for part-to-whole composition.